A nonprofit's development officer knows that her team stores documents in Box, so she wonders what happens if a search there for brand material comes back empty.

The discover-brand skill in Tribe AI's Brand Voice plugin for Claude Cowork tells Claude what to do when a platform returns zero results. Claude tries broader queries such as "marketing" or "sales". It checks whether the platform is actually connected and authenticated. It also notes the gap in the discovery report, because the skill regards the absence of content on a platform as useful information in itself. An empty result from Box would therefore lead to wider searches and a connection check, and the officer would see the gap recorded in her discovery report.